**Scan finished, verdict is neither pass nor fail. Safe to ship?**

*Plugins API, Claude Platform. Status `completed`, result `unknown`. I figured "not failed" is good enough.*

It isn't. Only `pass` and `warn` leave a plugin version unblocked, so treat `unknown` as blocking unless you know that content scanning is off.

The remedy for `completed` with `unknown` is to store a new version and read its scan. An organization-owned plugin in a `manual` marketplace takes an upload, while a plugin in a marketplace synchronized from Git gets its new version when you change the repository files and the next synchronization runs. If the new version reads `unknown` too and you have nothing to change in the files, contact support.